**Shutting down a laptop prototype without losing its conversations**

A developer prototyping a recipe-planning assistant has run self-hosted Claude Managed Agents on her laptop all afternoon. She wants the containers gone for the night, but tomorrow she needs the same agents and chat history.

The Docker Compose stack for self-hosted Claude Managed Agents is a development setup made of a server, a PostgreSQL database, and workers that run each session in its own sandbox container. To stop it, she runs this in the terminal that she keeps for Compose commands:

```bash
docker compose down --remove-orphans
```

The command deletes the containers. It keeps the database and the volumes that hold her sessions' files, so stopping the stack doesn't erase her work. Permanent erasure is a separate procedure, which adds the `-v` flag and then removes the session volumes.